**Q: I've always used port 4317 for OTLP with Claude Code on my machine. Same thing for cloud sessions?**

Not for cloud sessions in Anthropic-hosted environments. The session's network blocks ports such as 4317 and 4318, so an endpoint like `http://collector.example.com:4317` won't receive data from them. Serve the OpenTelemetry collector at an `https://` endpoint on port 443 and point Claude Code there. In a server-managed `env` block, the entry would be:

```json
{
  "env": {
    "OTEL_EXPORTER_OTLP_ENDPOINT": "https://collector.example.com:443"
  }
}
```

The same port rule holds for Claude Tag channel sessions, whose variables go in the cloud environment instead. The environment's network access level must also allow the collector's domain; if it doesn't, add that domain to the allowlist.